# How to write a first tool with the MCP Python SDK (version 1)

This walkthrough adds a small addition tool to an MCP (Model Context Protocol) server written in Python. A tool is a function on the server that Claude can call.

**1. Install the matching SDK.** The `FastMCP` code below, like the Claude Academy lesson on defining MCP tools, belongs to version 1 of the SDK. In a project of your own, install `"mcp[cli]<2"` to get that version.

**2. Import the two building blocks.** `FastMCP` creates the server, and `Field`, which comes from `pydantic`, describes parameters.

**3. Decorate a function.** Put `@mcp.tool` above it with a `name` and a `description`. The decorator registers the tool for you.

**4. Describe every parameter.** Give each one a `Field(description="...")`. These descriptions help Claude understand how to use the tool.

The finished file looks like this:

```python
from mcp.server.fastmcp import FastMCP
from pydantic import Field

mcp = FastMCP("DocumentMCP", log_level="ERROR")

@mcp.tool(
    name="add_ints",
    description="Add two integers together",
)
def tool_fn(
    a=Field(description="First number to add"),
    b=Field(description="Second number to add"),
) -> int:
    return a + b
```

Notice that the decorator gives the tool the name `add_ints`, while the Python function is called `tool_fn`; the two do not have to be the same. The function takes `a` and `b`, returns their sum, and declares `int` as its return type.